A data engineer keeps a small HTML status page for her pipelines and asks Claude to revise it while she codes. Her company turned tasks off in Claude Desktop, so she assumed that saved pages from Claude were out of reach.

Live artifacts, which are web pages that Claude saves, cover this. Claude Desktop v20.10192.0 (2026-12-29) added them to Code sessions on the user's computer in third-party (3P) deployments, even where the administrator had turned tasks off. Claude could find, change, and make live artifacts in those sessions. She can ask Claude in a local Code session to build the status page as a live artifact and update it later. An administrator who doesn't want them sets `liveArtifactsEnabled` to `false`, which turned them off.